**Security as the deciding factor for Tabnine**

Tabnine, an AI coding assistant, applies strict criteria for safeguarding customer data whenever it evaluates large language models. Such protection is a must for Tabnine's users in regulated industries and in the EU. According to Anthropic's case study, Tabnine's team was impressed by Claude 3.5 Sonnet's coding results during evaluation, but Claude's security posture was what sealed the deal.